`proof.md` is the deliverable of the solo skill in Anthropic's math-proof plugin, and it must be self-contained, with every argument the solution relies on written out in full. The skill explains that a referee reads it on its own and cannot open any other file, including the notes. Claude is told to write it when the problem is resolved or taken as far as possible, and the skill states that a partial answer is much more useful than none.